**Is there a single page in Claude Enterprise for reviewing security settings, and when did it appear?**

Yes. On November 5, 2026, Anthropic made the security center available in beta for Claude Enterprise. It is a new page in Organization settings. The security center gathers Claude's security settings for chat, Cowork, and Claude Code in one place and compares them with the configuration best practices that Anthropic recommends. Anthropic's changelog announced it as a beta release and listed it under the Enterprise account type for the Claude product.